**Seeing what an organization setting was before and after a change**

To learn which organization setting changed, and from what value to what value, query the Claude API's compliance activity feed with `GET /v1/compliance/activities`. The old value appears as `previous_value`, the new one as `current_value`, and the setting itself is identified by `type`. Parsing code should expect either value to be absent or null. The value's shape depends on the setting: `skills_api_enabled` uses booleans, while the Claude Science featured-skill lists use arrays of strings. These entries make up the `updates` array of a `ClaudeOrganizationSettingsUpdated` activity.